A startup sells an AI writing workspace where thousands of small businesses use Claude through the startup's product. Its CTO wants records of Anthropic staff viewing that traffic and plans to simply ask for them, as a friend's single-company deployment did.

That route is closed to this kind of deployment. Access Transparency, Anthropic's audit record of human access delivered through the Compliance API Activity Feed, is not available on request for platforms that serve Claude to their own end users. There is another path: attaching a customer-managed key, the encryption option known as CMEK, can turn it on. Platforms that offer Enterprise Frontier Safeguards to their customers have separate guidance on when and where Access Transparency turns on.

The CTO should contact the startup's Anthropic account representative and discuss the use case.